Where should a function's output go once the code has it? A developer making a dog-walking app has fetched conditions for Paris after `claude-opus-5-6` requested them, and his first idea is to paste "72°F and sunny" into an ordinary chat message.

The Claude Messages API has a dedicated block for this, called `tool_result`. It sits in the content array of a message whose role is `user`. Its `content` field holds the function's output. Its `tool_use_id` field repeats the `id` from the `tool_use` block, which is the block Claude used to request the call, and that match ties the answer to the request.

Given this call from Claude:

```json
{"type": "tool_use", "id": "toolu_abc123", "name": "get_weather", "input": {"location": "Paris"}}
```

the app appends this message to its raw HTTP request:

```json
{"role": "user", "content": [
  {"type": "tool_result", "tool_use_id": "toolu_abc123", "content": "72°F and sunny"}
]}
```